**Q: How are Zoom Scribe webhooks signed, and why would my signature check keep failing?**

According to the Scribe troubleshooting guide in the Zoom plugin from anthropics/knowledge-work-plugins, the current sample pattern uses two headers, `x-zm-signature` and `x-zm-request-timestamp`, with an HMAC-SHA256 signature that carries a `sha256=` prefix.

When verification fails, the guide gives three things to confirm. First, capture the raw request body before any JSON parsing. Second, make sure the timestamp header was included in the signed string. Third, check that the shared secret your code uses matches the one in the job notification config.